**`headersHelper` from a repository or plugin: credentials removed**

A `headersHelper` is a shell command that Claude Code runs to produce headers for a Model Context Protocol (MCP) server. When a repository or plugin supplies it, it is a command you didn't write, so Claude Code runs it without the credential variables from your environment, such as `ANTHROPIC_API_KEY`. The removal covers servers in a project `.mcp.json`, servers in a plugin, and inline servers in an agent file that comes from your project or from an `--add-dir` directory.